**What exactly is Ralph Loop, and where does it come from?**

Ralph Loop is a plugin for Claude Code, published in Anthropic's GitHub repository anthropics/claude-plugins-official under the directory plugins/ralph-loop. It implements the Ralph Wiggum technique, an iterative development methodology based on continuous AI loops, which Geoffrey Huntley pioneered. The technique takes its name from the character in The Simpsons. In practice the plugin keeps Claude working on one task by handing it the same prompt again and again, so that each pass can build on the files left by the previous one.